# Glossary of prefixes in Compliance API keys and IDs

Strings in Anthropic's Compliance API announce their kind through a prefix, and the prefix often explains a 404 `not_found_error`.

**`sk-ant-api01-`** marks a Compliance Access Key, and **`sk-ant-admin01-`** marks a Console Admin API key. These are the two key types accepted for key-based calls, and both go in the `x-api-key` header. When a missing or wrong key produces a bare `Not found`, inspecting that header and the prefix is the fix.

**`claude_file_`** marks a file. A failed lookup returns `File not found: ` followed by a UUID, from the file endpoints and the generated-file endpoints alike. The UUID is the file's underlying identifier, so it won't match the ID you sent.

**`claude_proj_file_`** marks a project file. Its failure message is `No file is found with the provided id.` Every save assigns a new ID, so an older ID usually fails even though the file remains. The current ID comes from `GET /v1/compliance/apps/projects/{project_id}/attachments`.

For both file kinds, the 404 can also mean that the file was deleted or isn't in any organization your key can read.

**`claude_gen_file_`** marks a tool-generated file. The wording of its 404 varies with the endpoint, the ID's form and what is missing. The metadata endpoint says `Generated file not found`. The content endpoint says `Generated file content not found` or `File content not found`. Either one can say `File not found` or `Chat conversation not found`.

**`claude_artifact_version_`** marks an artifact version. Both artifact endpoints report `Artifact version not found`.

Generated files and artifact versions share one remedy whatever the wording: look up the chat they came from with the Get chat messages call.